Restarting a Claude Code self-hosted orchestrator without interrupting `spawn-runner` hooks in progress depends on how it was started. The goal is a period after `SIGTERM` in which running hooks can complete, such as the 70 seconds below:

```bash
claude self-hosted-runner orchestrator \
  --environment-secret-file /etc/claude/environment-secret \
  --hooks-dir /etc/claude/hooks \
  --shutdown-drain-sec 70
```

The last flag, `--shutdown-drain-sec`, sets the maximum wait. A Claude Code release before v2.1.299 doesn't accept it and quits on launch, printing `error: unknown flag --shutdown-drain-sec`. Self-hosted environments, where the orchestrator runs these hooks to start on-demand runners, are available as a public beta to Team and Enterprise plans.